Legacy ZDR, short for legacy zero data retention, blocks browser requests to the Claude API, as do HIPAA readiness and some other organization and workspace settings. A blocked request gets a 401 `authentication_error` even though its credential is valid, and the message begins `CORS requests are not allowed for this Organization`. Sending the `anthropic-dangerous-direct-browser-access` header doesn't lift the block, and no Claude Console setting overrides it.